A product owner told Claude what she wants done with her team's inventory application, and she wonders how that wish turns into actual build steps. In the code-modernization plugin, `/code-modernization:modernize` writes her goal, target and what must stay true to `INTENT.md`. The modernize-brief command makes that file the objective of the plan and never overrides it with a guess.

Her goal decides each phase's build command:

- A newer version of the same technology means `uplift`, a same-stack version bump.
- A rewrite in another technology means `transform`, a cross-stack module rewrite.
- A rebuild on a new architecture means `reimagine`, a greenfield rebuild.

When the target is a newer version of the same stack, `uplift` is the path, not `transform`. If no `INTENT.md` exists, the pattern in the assessment decides.